**Early closing versus a scheduled end of a survey**

An in-app survey that runs until its end date leaves no closing event in the Claude API's compliance feed (`GET /v1/compliance/activities`), so a missing record does not show that the survey is still open. An entry appears when an organization admin stops response collection early by closing the survey ahead of that date. The entry names the survey through `survey_id`, and its type is `claude_survey_closed`.